**Nine categories of batch request failure**

A failed request in a Claude API Message Batch falls into one of nine categories. An invalid request is `invalid_request_error`, and a missing resource is `not_found_error`. Authentication, billing and permission problems are `authentication_error`, `billing_error` and `permission_error`. Rate limiting is `rate_limit_error`, a timeout is `timeout_error`, an internal server error is `api_error`, and overload is `overloaded_error`. The value appears in the `type` field of the nested `ErrorObject` in an `"errored"` result.